Once a Claude API response has been returned, one arrangement leaves no stored copy of the prompt or response at rest, apart from what legal compliance or combating misuse calls for. That arrangement is zero data retention (ZDR). Another arrangement accepts that data may be retained and guards protected health information (PHI) with safeguards instead, and it is called HIPAA readiness. Their feature coverage differs: context editing, for example, is ZDR eligible but not HIPAA eligible.